A family office analyst has to show a pessimistic, a likely and an optimistic valuation in a meeting, and wants to flip between them by changing one cell.

The dcf-model skill in Anthropic's financial-services repository has Claude create separate scenario blocks for the Bear, Base and Bull cases. Within each block, assumptions run horizontally across the projection years. The model picks the active case with an IF formula:

```
=IF($B$6=1,[Bear cell],IF($B$6=2,[Base cell],[Bull cell]))
```

Entering 1 in `$B$6` selects the Bear cell, 2 selects the Base cell, and any other value falls through to the Bull cell. The skill also tells Claude to verify that each formula references the correct scenario block cells, so the analyst's switch pulls the intended assumptions for each year.